The tunnel domain, shown on the tunnel's page in claude.ai, determines the names on a server certificate that you issue for a Claude Enterprise MCP tunnel under "Your own server certificate". You pick one of two forms. The wildcard form is `*.<your-tunnel-domain>`. The other form names the hostname of each route, for example `docs.abc123.tunnel.anthropic.com`.